Reviewing a pull request at a genealogy-research site, a senior engineer sees that a teammate has rewritten the whole Claude spend client, down to the pagination helper, in order to leave the legacy Usage and Cost API. Much of that diff can be reverted.

The Usage and Cost Analytics API (beta) keeps several things as they were. The same credential works, and the `anthropic-version` header stays. Ranges are still given as `starting_at` and `ending_at`, array parameters still end in `[]`, and the field names for pagination, tokens and cost are the same. The usage endpoint still accepts the bucket widths `1m`, `1h` and `1d`.

Review time belongs on what does differ, such as the added `anthropic-beta: analytics-usage-cost-2026-08-24` header, the width parameter's new name `time_bucket_width`, and `data` arriving as ranked rows with `group` and `usage` or `cost` objects.